The sandboxed shell in Claude Desktop on 3P is the isolated environment where commands that the agent runs in a task, such as `curl`, `pip`, and `npm`, execute. On macOS it can be left with no proxy while the app is proxied. The reason is that macOS can refuse to download the shell's copy of the PAC (proxy auto-configuration) script from a plain `http://` address. Serving the script over `https://` resolves it.